**Setting base colors and text for an MCP App in Claude**

An MCP App, an interactive interface inside a Claude conversation, can get 16px text at a 1.4 line height and colors that adapt to light and dark mode by applying host tokens to its container. The size comes from `font-text-md-size` and the line height from `font-text-md-line-height`. The colors come from `color-text-primary` and `color-background-primary`. An example container class named `.my-app` brings the four together:

```css
.my-app {
  background: var(--color-background-primary);
  color: var(--color-text-primary);
  font-size: var(--font-text-md-size);
  line-height: var(--font-text-md-line-height);
}
```